**Testing of Claude Opus 5.6 went well in development, and we send a lot of requests through the Claude API. How should the cutover itself go?**

In stages. On the Claude API, heavy traffic should be shifted to Claude Opus 5.6 (model ID `claude-opus-5-6`) gradually instead of in a single switch. That advice holds no matter which model carries the load now, so a team on Claude Opus 5.5 follows it just as a team on Claude Opus 4.1 or Claude Sonnet 5.6 does. Your development testing satisfies a separate migration step, which comes before any production switch. The gradual move is an additional step, and it is tied specifically to heavy traffic on the Claude API.